Five Claude Code jobs were running for Dele, a QA engineer, and one had stopped to ask something. Its row cut the question off mid-sentence, so he kept opening the whole conversation merely to read a single line.

The peek panel in agent view handles this. Agent view (`claude agents`, in research preview) lists background sessions as rows, and peeking lets you check on a session and reply without attaching to the full conversation. In Claude Code v2.1.205, the peek panel began opening with the full status sentence and, for a session waiting on you, its exact question above the reply input. In v2.1.207, it began opening with the sentence the row truncates. It also started showing how long a blocked session had waited as one line, such as `waiting 3m`, instead of prefixing the same timestamp to both the status sentence and the question.